In Binder Gauntlet, the miniprotein binder skill from anthropics/life-sciences, physics-based and licence-gated checks are not part of a run by default. Rosetta or FoldX energies, along with dedicated predictors of aggregation, solubility and T-cell epitopes, remain listed under "not checked" in the validation dossier. They stay there until the user adds the tools to their image and to `TOOLS.md`, the file that tells Claude how to call each tool. After that, the skill uses them.